Some contract issues go beyond what the reviewer is authorized to decide. Anthropic's Commercial Counsel plugin measures that against the matrix in `~/.claude/plugins/config/claude-for-legal/commercial-legal/CLAUDE.md`, and an issue that exceeds it is handed to the escalation-flagger skill for routing and a drafted ask. Before that check, Claude is to run every applicable review skill in sequence, complete each workflow in full, and merge the results into a single memo. Both instructions are steps in `/commercial-legal:review`.